`compliance-check`, a skill in Anthropic's Legal Productivity Plugin, is meant for three situations: launching a feature that touches personal data, handling a marketing or product proposal that has regulatory implications, and finding out which approvals and jurisdictional requirements apply before proceeding. Its argument hint is "<action or initiative to check>", and the user supplies a description of what they plan to do. The invocation is:

```
/compliance-check $ARGUMENTS
```

One example description the skill offers is "We want to launch a referral program with cash rewards".